**We're on a Claude Team plan. My understanding is that certified queries and live sharing in Claude Data are both on by default for us. Correct?**

Yes, on Team plans both features are on by default. Certified queries let your data team certify the official queries it has approved so that new dashboards can reuse them. Live sharing lets people in your organization who open a dashboard you've shared see results from your connections, even when they lack access to the underlying data source. If your admins want live sharing off, they can turn it off in Organization settings > Artifacts.